A Security posture attestation is saved on a control's check result or value, and when the current one differs, the attestation ends automatically. The named control then deserves a review. The Compliance API Activity Feed reports this, sometimes late, and the report is not a sign that the `review_date` end date has gone by. A security information and event management (SIEM) rule finds these events like so:

```sql
type == "org_security_control_attestation_updated"
AND action == "lapsed"
```

The identifying `action` value is `lapsed`.